**Q: Why 1.32.0 specifically? The `ant` minimum for the Claude Managed Agents Kubernetes sandbox worker looks arbitrary.**

That release introduced two behaviors the worker depends on. Version 1.32.0 is the first `ant` CLI release that reads a work item's secret payload from `ANTHROPIC_WORK_SECRET_FILE`, and the first that runs with no environment key. In the Kubernetes recipe for Claude Managed Agents self-hosted sandboxes, the environment key sits in a Kubernetes Secret and the dispatcher is its only reader, so the worker has to run without it. Releases before 1.32.0 lack that support, and an image built with an older `ANT_VERSION` has a worker that refuses to start.